A translation agency compares glossary suggestions across Claude models with one PHP script, and the script says nothing about reasoning at all. The developer assumes that this silence makes the test conditions identical.

It does not, because leaving out the `thinking:` argument in the Anthropic PHP SDK means different things by model:

- Claude Opus 4.7 and Claude Opus 4.8 do not think.
- Claude Opus 5 has thinking on by default and runs adaptive thinking, where Claude decides when and how much to think.
- Claude Opus 5.5, Claude Opus 5.6 and Claude Sonnet 5.6 always think.

An explicit setting removes the ambiguity:

```php
thinking: ['type' => 'adaptive'],
```

On Opus 5, Opus 5.5, Opus 5.6 and Sonnet 5.6 this line is equivalent to omitting the argument. On Opus 4.7 and 4.8 it requests the adaptive thinking that omission would leave off.